Two quick looks in the Claude Console tell a Claude Platform admin whether setup of a customer-owned Google Cloud Storage bucket can begin. Is Enterprise Frontier Safeguards (beta) available to the organization? A **Configure** button for it on the Programs page means yes. Is Google's storage offered? Open Data retention, select **Organization** at the top, and try it. If the choice is unavailable, talk to your Anthropic account team ahead of any organization policy check. The option to look for is **Google Cloud Storage** under **Connect storage**.